**Q: Addepar holds both alts and liquid positions. I assume that if I name Orion Connect as book of record, the alts brief still pulls my client's alternatives from Addepar?**

It does. Under the alts-brief skill in Anthropic's Claude for Financial Advisors plugin, Addepar's first read carries only the Step 1 (alts) fields while the book-of-record question for the liquid book is open. If you name Addepar, its Step 2 (liquid) fields go out in a second read. If you name another platform, Addepar still gets its Step 1 read, and its Sources entry gives that read's status and says its liquid book wasn't read. Any liquid platform you didn't name is not read for Step 2.